`data`, in the example 200 response of the beta Send Events endpoint for Claude Managed Agents on Amazon Bedrock, returns the `user.message` that was sent. The event keeps its `type` and `content` and also carries an `id` starting with `sevt_`, a `sent_by` object and a `processed_at` timestamp:

```json
{
  "data": [
    {
      "id": "sevt_011CZkZGPp1iBcp4kaQSihUm",
      "content": [
        {
          "text": "Summarize claim 2291.",
          "type": "text"
        }
      ],
      "sent_by": {
        "arn": "arn:aws:iam::111122223333:role/ExampleRole",
        "role_id": "AROAEXAMPLEID",
        "type": "role_actor"
      },
      "type": "user.message",
      "processed_at": "2026-03-15T10:00:00Z"
    }
  ]
}
```